GitHub repositories, loaded plugins, service credentials, allowed or blocked domains, and instructions all belong to one kind of object when Claude works in Slack. That object, a named set of access to an organization's tools, is the Claude Tag Bundle. A script can modify any of those parts and attach the result to a workspace or a channel through the Claude Tag API, which is in beta and restricted to Claude Enterprise organizations.